**Apply to: choosing products for a Claude for Government connector**

**Apply to** is the list in the Claude for Government connector wizard where the administrator ticks the products that should receive a connector, the link between Claude and a service's MCP server. The entry labeled **Microsoft 365** stands for the Claude for Microsoft 365 add-in. That add-in has two limits: it cannot receive a connector that uses OAuth, and it cannot receive a connector that has any tool switched off.